**From model to agent: how Claude Code is put together**

A chat-based assistant answers with text, and the person reading it has to apply that text by hand. Agentic coding is a different workflow: the AI reads files, runs commands and makes changes autonomously, while the developer watches, redirects or steps away. Claude Code belongs in this second category because it has tools that let it act, not just advise.

A language model needs supporting machinery to work this way. That machinery is called an agentic harness, meaning the tools, context management and execution environment that turn a language model into a capable coding agent. The two names are easy to confuse, so it helps to keep them apart: Claude is the model, and Claude Code is the harness around it. The harness supplies five things:

- file access
- shell execution
- permission gating
- memory loading
- the loop that chains actions together

The last item has its own name, the agentic loop. For every task, Claude gathers context, takes action, verifies the results, and repeats until the task is done. Each tool use returns information that informs the next step. A test run that fails, for example, gives Claude output to work from on the following pass. The developer is not locked out while this happens and can interrupt at any point to redirect the work.

The loop also explains where customization fits. Most of Claude Code's extension points, including hooks, skills and MCP, plug into specific phases of the agentic loop.